**Q: I've worked out which of Claude Code's two config files I don't need. Can I `rm` it and relaunch?**

Move it instead of deleting it, so you can restore it if you picked wrong. To end the "Two Claude Code config files exist" message, which concerns `~/.claude/.config.json` and `~/.claude.json`, follow this order:

1. If several hosts share the home directory, update each to the version the message names or later.
2. Stop your Claude Code processes on every host.
3. Move the unwanted file out of its folder.
4. Hold off on starting Claude Code anywhere until no host still shows the file at its old path.

Once one of the two files is gone, the message stops.